Round four of a minor-league baseball site's Claude-powered game recap writer scored best on the cases nobody read while iterating. Round seven scored best on the cases the developer studied every day, and it is the one she likes.

Eval hill-climbing settles the choice on the test split. The train split holds the cases read during iteration, and the test split holds those kept apart for scoring. When the loop ends, the codebase is put at the version that won on test, which here is round four. The headline is the test-score delta between baseline and that winner. Both numbers already exist from the per-round runs, so she only has to look them up.

Train improvement is supporting detail. If the test delta falls within noise of zero, the report says so plainly and recommends not merging.